Month end is close, and the bookkeeper at a roofing contractor has three questions from the owner: how revenue moved over the year, how much customers still owe, and which advertising is bringing in work.

The Trussi AI plugin, which connects the Trussi roofing CRM to Claude, can pull these figures. It retrieves month-by-month revenue, AR/collections (AR meaning accounts receivable, the money still owed to the company) and marketing-channel performance. It also supports reviewing profit analysis, insurance supplements and worksheets, which show signed value, the amount collected and the balance due. The listed tools include `trussi_get_revenue_trend`, `trussi_get_collections`, `trussi_get_marketing_channels`, `trussi_get_profit_analysis`, `trussi_get_project_worksheets` and `trussi_list_project_supplements`. The bookkeeper can put each question to Claude in the chat and have it answered from the Trussi data her account allows.